`get_weather` is an example tool for the beta tool runner in the Claude TypeScript SDK, defined with `betaZodTool`. It takes one described string, `location`, and sets `eager_input_streaming: true` so that its arguments stream as they are generated. Supplying that setting among the `betaZodTool` options works on `@anthropic-ai/sdk` 0.136.0 and later; older releases need it spread onto the returned tool.

```typescript
const getWeather = betaZodTool({
  name: "get_weather",
  description: "Get current weather for a location",
  inputSchema: z.object({
    location: z.string().describe("City and state, e.g., San Francisco, CA"),
  }),
  run: async ({ location }) => `72°F and sunny in ${location}`,
  eager_input_streaming: true,
});
```